Last week, Darnell disabled a leaked partner token in his company's secret manager, yet the self-hosted Agent Proxy for Claude Code kept sending it. His homemade sync script, which copies secrets from a store other than AWS Secrets Manager or Google Cloud Secret Manager into files, simply left the old file alone whenever a fetch failed.

The root script must tell two kinds of failure apart. When the failure means "try again later", such as a timeout, it keeps the last file in place. On any other failure, such as a secret that was deleted or disabled, it removes the file from `/run/agent-proxy-secrets/`, so the revoked secret stops being sent. The proxy reads `file:` values on every request and refuses with HTTP 502 any request needing a value it can't read. Darnell adds that branch to his error handling.